**Listing a parent domain does not admit its subdomain**

A developer who permits `example.com` in a Claude Managed Agents cloud environment with `limited` networking might expect a web tool entry of `docs.example.com` to qualify. It does not. Subdomain coverage is automatic for entries in the domain lists of `web_search` and `web_fetch`, whereas the environment compares exact hosts unless a `*.` prefix is present. To include that tool entry, set `allowed_hosts` to `["docs.example.com"]` or `["*.example.com"]`. Managed Agents uses the `managed-agents-2026-04-01` beta header.